An OAuth app privilege token lets a Zoom Meeting SDK app use raw recording without requesting permission from the host. The Zoom plugin's Windows guide gives three steps. First, the OAuth app requests the scope `Meeting_token:read:admin:local_recording` (admin) or `Meeting_token:read:local_recording` (user). Second, it calls the REST API:

```
GET /meetings/{meetingId}/jointoken/local_recording
```

Third, it passes the token to the SDK through the `app_privilege_token` join parameter.